A beekeeping supply shop's ordering agent has always checked one wholesaler's price list. The developer pasted the link into the agent's standing instructions a year ago. Following a server upgrade, the agent reports that it can't open the page, although the link works in a browser.

The shop moved from self-hosted Claude Managed Agents 0.18.0 to 0.20.0, and 0.20.0 restricted the `web_fetch` tool: it fetches only URLs that come from certain sources. A system prompt isn't one of them, so a fetch that succeeded in 0.18.0 is refused.

The fix is to change where the link arrives. When a URL comes from somewhere else, such as a system prompt, send it in a user message. The shop's app can include the price list address in the message that begins each ordering task.